**Q: For a retrieve-then-answer setup over legal documents, I figured I need one model for everything so results stay consistent. Is that how Anthropic's example does it?**

No, the Claude Cookbook's Summary Indexed Documents example divides the work between two models. In that Python pipeline, each document is summarized, the summaries are ranked against a query, and clauses are pulled from the best match.

Ranking goes to `claude-haiku-5-5`, chosen as a cheaper, faster model for that job. It receives one summary and the query per call and returns a relevance number. `claude-sonnet-5-5` takes the other two jobs: it writes the summaries that form the index, and it extracts the relevant clauses from the selected document while answering the query. The model is set in each `client.messages.create` call through the `model` parameter.